A landscaping chain is moving its Office users from an AWS-based Claude setup to an Azure-based one. Lena, who maintains the internal architecture diagram, assumes she can just swap the provider's name and leave the rest as it was.

The arrangement differs when the Claude for Microsoft 365 add-ins use Microsoft Foundry, formerly called Azure AI Foundry. On Foundry, Anthropic operates the Claude models as an independent processor for Microsoft, and Anthropic's data use terms apply. This holds whether the add-in calls the Foundry resource directly or goes through an LLM gateway.

Lena's diagram also depends on where the Foundry deployment is hosted. For a deployment hosted on Anthropic, prompts and responses are processed on Anthropic's infrastructure, so the arrow goes there. For one hosted on Azure, Anthropic processes prompts and completions on Azure infrastructure. She needs to find out which kind her company has before drawing it.